`continuation(response.content)` builds the extra message for the first attempt in Python fallback credit recovery (Claude API beta, `fallback-credit-2026-07-01`). It removes blocks of type `tool_use`, applies `rstrip()` to the last block's text if that block is text, and returns an assistant message. The attempt sends `[*messages, continuation(response.content)]` to the other model with the refusal's credit token.

```python
def continuation(content: list[BetaContentBlock]) -> BetaMessageParam:
    blocks = [block for block in content if block.type != "tool_use"]
    if blocks and blocks[-1].type == "text":
        blocks[-1] = blocks[-1].model_copy(update={"text": blocks[-1].text.rstrip()})
    return {"role": "assistant", "content": blocks}
```